Listing an Agent Skill in a Messages API `container` doesn't mean Claude reads all of that Skill's instructions at the outset. The complete instructions load only at the point where they're needed. What Claude gets up front, by way of the system prompt, is the name and description of every Skill specified. These two fields are the Skill's metadata, and the loading step that supplies them is called metadata discovery.